**Commit message: switch the refactoring agent to Claude Opus 5.6**

This change updates the Python parameters that our coding agent sends to the Claude Messages API. The agent previously ran on Claude Opus 5 with thinking switched off.

```python
params = dict(
    model="claude-opus-5-6",
    max_tokens=128000,
    output_config={"effort": "medium"},
)
```

**Removed the `thinking` field.** The old parameters carried `thinking: {"type": "disabled"}`. Claude Opus 5.6 has adaptive thinking on at all times, and it answers that setting with a 400 error whichever of the five effort levels is chosen. Omitting the field is the fix. (The C# and Go SDKs spell it `Thinking`.) From now on, effort is our main control over the amount of thinking and the cost of a request.

**Added `output_config`.** Effort, the setting for how many tokens Claude spends on a response, is passed as the `effort` key inside `output_config`. With no value, the model's default applies, and naming the default explicitly behaves exactly the same as leaving it out. We name it so that readers of the code can see it.

**Raised `max_tokens` to 128,000.** That is the maximum for Claude Opus 5.6 and the recommended limit for agentic coding. Non-coding work at `xhigh` or `max` effort would start at 64,000 instead. Limits of this size call for a streamed response, so the agent sends these parameters as a streaming request.

**Follow-up required.** The effort level has to be retested. Our old code set none, so it ran at `high`, the default on Claude Opus 5 and earlier Opus models, while the Claude Opus 5.6 default of `medium` sits one level below that. Services arriving from Claude Opus 5.5 need retesting as well, because a given level yields a different amount of thinking on Claude Opus 5.6.